Someone who runs a professional Instagram account and wants Claude to examine how its Reels, Stories and carousels perform, or to look at reach, engagement, retention and follower growth, can find a plugin for that job in the Claude marketplace. It works on Instagram Insights analytics, its listing carries an "Add to Claude" link, and its name is Instagram Insights – Automations.app.